**I'm new to this. My PDF is a scan, and I gather Anthropic's PDF skill turns the pages into pictures and reads those. Is that how it works?**

Yes. For text extraction issues with scanned PDFs, the PDF skill's reference in anthropics/skills (`skills/pdf/REFERENCE.md`) falls back to OCR, optical character recognition, which reads text out of images:

```python
import pytesseract
from pdf2image import convert_from_path

def extract_text_with_ocr(pdf_path):
    images = convert_from_path(pdf_path)
    text = ""
    for i, image in enumerate(images):
        text += pytesseract.image_to_string(image)
    return text
```

Two libraries share the work. `convert_from_path(pdf_path)` from pdf2image converts the pages to images, and `pytesseract.image_to_string(image)` reads each one. The function `extract_text_with_ocr` appends each result to a single string and returns the concatenated text.